Marcus manages operations for a remodeling business whose staff spend their afternoons clicking through estimating screens while homeowners wait for a call back. He has to tell the partners in a few sentences what a proposed new tool is supposed to improve.

The Claude marketplace listing for the Verisk XactRestore plugin states its purpose. The plugin aims to make estimating faster, more intuitive and easier to review, "so teams spend less time wrestling with software and more time helping homeowners." Marcus should present these as the listing's stated aims. The method behind them is natural-language estimating: the plugin connects Claude to Verisk's XactRestore, and a restoration or remodeling professional describes the needed work in order to build or refine an estimate. Claude can then create rooms, add and adjust line items, apply Quick Estimates and surface pricing details.